A security administrator at a telehealth company keeps emailing engineers to stop using Amazon Bedrock and pasted API keys with Claude Code, and the reminders don't stick. Those connections aren't eligible for the HIPAA configuration, the Claude Enterprise setting for organizations that handle protected health information under a Business Associate Agreement with Anthropic.

Managed settings, which an organization deploys for its developers, can replace the emails. They can block cloud providers, gateways, and credentials set with `ANTHROPIC_API_KEY`, `ANTHROPIC_AUTH_TOKEN`, or `apiKeyHelper`.

```json
{
  "forceLoginMethod": "claudeai",
  "allowedProviders": ["anthropic"]
}
```

With `forceLoginMethod` or `forceLoginOrgUUID` set, Claude Code refuses sessions that authenticate with any of those three credentials. When `allowedProviders` is `["anthropic"]` in endpoint-managed settings, the kind deployed to computers, Claude Code refuses to start on a cloud provider or gateway. Some sessions aren't blocked by these keys.